`${devcontainerId}` is a variable that can go in the source name of the volume holding Claude Code's `~/.claude` state in a dev container. Including it isolates that state per project, whereas a fixed name shares one volume across all repositories. The reference dev container configuration in the `anthropics/claude-code` repository uses it for exactly this reason:

```
source=claude-code-config-${devcontainerId}
```